**`structuredContent` paired with an image block (TypeScript)**

`structuredContent`, the optional JSON object on a tool result, can accompany an image block in a TypeScript custom tool handler for the Claude Agent SDK. Here it holds a chart's series name, unit and data points, and the `content` array holds the chart. `chartPngBuffer` is a `Buffer` of the rendered PNG bytes, encoded as base64 for the `data` field. On a successful call Claude receives both the JSON and the image.

```typescript
return {
  content: [
    {
      type: "image",
      data: chartPngBuffer.toString("base64"),
      mimeType: "image/png"
    }
  ],
  structuredContent: {
    series: "temperature_2m",
    unit: "fahrenheit",
    points: [62.1, 63.4, 65.0, 64.2]
  }
};
```